How long a streamed Claude Messages API response takes to deliver its first `content_block_delta` event can be read from OpenTelemetry traces. The measurement, in seconds as a `double`, is `gen_ai.response.time_to_first_chunk` on the `anthropic.messages.create` span. Non-streaming responses don't have it, and a stream needs such an event for there to be a value. To pick out streamed requests, filter on `gen_ai.request.stream` being `true`: requests that don't set `stream: true` have no such attribute on their SDK or API spans, rather than a `false` value.